# Bug report and reply: two `anthropic-version` values on one Java request

**Report.** Our service left v2 of the Claude API Java SDK for the release that uses API version `2026-10-21`. We have an interceptor, a hook that rewrites outgoing requests, which sets the API version itself. Requests now come out of it with two values for `anthropic-version`. When I wrote a unit test to reproduce this, the test died with an `IllegalStateException` before it reached the interceptor.

```java
// Interceptor
request.toBuilder()
    .putHeader("anthropic-version", version)
    .build();

// Test input
HttpRequest request = HttpRequest.builder()
    .method(HttpMethod.GET)
    .build();
```

**Reply.** These are two separate SDK changes.

The duplicate comes from a change in ordering. Under v2, the backend attached the default `anthropic-version` header once interceptors had finished, so yours never saw it. The client now adds the default first, and the header is already on the request when your code runs. `putHeader` then adds your value as a second one. Overwrite it instead:

```java
request.toBuilder()
    .replaceHeaders("anthropic-version", version)
    .build();
```

The exception comes from the test input. Version 2 accepted an `HttpRequest` with no base URL and returned `null` from its `baseUrl()`. In the new release, `build()` throws `IllegalStateException` in that case, so supply one:

```java
HttpRequest request = HttpRequest.builder()
    .method(HttpMethod.GET)
    .baseUrl("https://api.anthropic.com")
    .build();
```

Requests that the SDK builds already carried a base URL, which is why only your hand-built request hit the exception. The return type of `baseUrl()` remains `String`, and the value is now never `null`.